Skip, download, convert, write: those are the steps that turn each listed file of a Claude Managed Agents (beta) session into a copy on disk. The write target is built from the file ID, because the `filename` value cannot be trusted and must stay out of paths. Below, `files` is the result of `client.beta.files.list` scoped to the session, `outDir` is an existing local folder, and the TypeScript SDK's `client.beta.files.download` does the fetching.

```typescript
for (const f of files.data) {
  if (!f.downloadable) continue; // skip
  const resp = await client.beta.files.download(f.id); // download
  const buffer = Buffer.from(await resp.arrayBuffer()); // convert
  const outPath = `${outDir}/${f.id}`;
  fs.writeFileSync(outPath, buffer); // write
}
```